**Reference: the goal of a hillclimb and what depends on it**

In the `/claude-api hillclimb` workflow, a Claude-powered app is improved round by round against a fixed eval. The goal is settled before anything else, because the loop behaves differently depending on it.

| Goal | Treatment of the headline metric |
|---|---|
| Raise the headline metric | It is improved. Recommended when the eval is new and has obvious room. |
| Cut cost per request | It is held within noise of baseline. |
| Cut latency | It is held within noise of baseline. |
| Move to another model | It is recovered on the new model. |

The choice defines three terms for the rest of the loop.

**Primary target.** The metric that the analyzer, the step that studies each round's results, is pointed at.

**Stopping metric.** The metric in which the stopping condition is expressed.

**Guardrails.** All remaining recorded metrics. The loop does not try to improve them; it requires that they not regress outside noise. In a cost climb, for instance, accuracy is a constraint and cost is the thing being moved.

The goal persists in `_state.json`, the loop's state file. A cost climb that holds accuracy stores:

```json
"approve_each_round": false,
"goal": {"target": "cost_usd", "direction": "lower", "hold": ["accuracy"]}
```

Here `target` names the metric to move, `direction` says which way, and `hold` lists what must stay steady. The stored goal keeps a session that resumes later from quietly reverting to raising the score.